The W3C `traceparent` header is where the Claude API reads each request's trace context. It lets the OpenTelemetry spans that the API emits nest under your application's own spans; by default, API spans sit in their own traces. The header's sampled flag also controls emission. When the flag is off, the API emits neither the request's span nor the spans under it.